# Canceling work in the Claude Message Batches API

A Message Batch is a set of requests that the Claude Message Batches API processes under one ID. When that work is no longer wanted, the Claude API offers one endpoint to stop it:

```
POST /v1/messages/batches/{message_batch_id}/cancel
```

The single path parameter, `message_batch_id`, is a string holding the ID of the batch to cancel.

**The window for canceling.** Cancellation is possible at any moment before the batch's processing ends.

**The `canceling` state.** A cancel call starts a process rather than halting everything at once. After cancellation is initiated, the batch moves into a `canceling` state. While it is there, the system may finish requests that are already in progress and cannot be interrupted, and it finalizes the cancellation afterward.

**What cancellation does not promise.** Because non-interruptible requests may run to completion, a cancel call can end with no canceled requests at all. An accepted cancellation is therefore not evidence that any particular request was stopped.

**Measuring the effect.** Two places describe the outcome, and they answer different questions:

- *How many requests were canceled?* The `canceled` field inside the batch's `request_counts` object gives the number.
- *Which requests were canceled?* The count cannot identify them. The individual results within the batch show which specific requests were canceled.

An application that must resubmit only the stopped requests, for example, needs the individual results, while a dashboard that reports totals can read `request_counts`.